**Key rotation in MCP Registry DNS authentication**

Key rotation for DNS authentication on the official Model Context Protocol (MCP) Registry, currently in preview, takes more than adding a TXT record for the new public key. DNS authentication proves domain control through a `v=MCPv1` TXT record on the domain apex, such as `example.com`, and the previous record must be removed from the apex during rotation. A stale record left in place is tried first and causes verification to fail.